A security firm's owner has guards who start at 10 PM and finish the next morning, and she operates in a state that counts overtime by the day. She has never written down how either should be handled.

The payroll-prep skill in Anthropic's Small Business plugin has a default for each. In daily-overtime states, the owner's rule wins. If the owner has not stated one, Claude applies weekly overtime and says so explicitly, which lets her see the assumption and correct it. For a shift that crosses midnight, the hours belong to the day the shift started, unless the owner's policy differs.

A guard's shift from Monday night into Tuesday morning therefore counts toward Monday until she says otherwise. Once she states a daily overtime rule, that rule takes precedence over the weekly default.